**Does the advanced MCP course include walkthroughs?**

*Question:* A colleague told me the features part of Claude Academy's advanced Model Context Protocol (MCP) course is just three lessons with no walkthroughs. Is that right?

*Answer:* Your colleague has the topic count right but missed half the lessons. In "Model Context Protocol: Advanced Topics" on Claude Academy, the "Core MCP features" part covers three topics: sampling, log and progress notifications, and roots. Each topic gets a lesson and then a walkthrough lesson directly after it. That makes six lessons, in this order:

1. Sampling
2. Sampling walkthrough
3. Log and progress notifications
4. Notifications walkthrough
5. Roots
6. Roots walkthrough